`allowed_inference_geos`, nested under `data_residency` in the Anthropic Terraform provider's `anthropic_workspace` resource, is a List of String naming the inference geos the workspace permits. It either lists specific geos or allows all of them through the value 'unrestricted', which is also the default when it is omitted. In Terraform, the API value "unrestricted" is expressed as a list with one element. Removing the setting from the configuration keeps the current value.

```terraform
allowed_inference_geos = ["unrestricted"]
```